# How to resume a Claude Code session with the same setup

A Claude Code session is a saved conversation tied to a project directory. Resuming it from the CLI brings back the conversation, but most of the launch setup has to be supplied again.

**1. Repeat your launch flags.** With `claude --continue` or `claude --resume`, Claude Code doesn't restore flags such as these:

- `--mcp-config` for MCP servers
- `--plugin-dir` for plugins
- `--add-dir` for directories
- `--settings` for extra settings
- `--fallback-model` for fallback models
- `--tools`, `--allowedTools` and `--disallowedTools` for tool access

Skip this step in two cases: when you reopen a background session while it runs, and when you resume a stopped background session by its full session ID with `--bg`.

**2. Include directories you added mid-session.** A directory added with the `/add-dir` command also comes back through the flag:

```
claude --continue --add-dir ../shared
```

**3. Check the permission mode.** When you resume from a terminal without `-p`, using `claude --continue`, `claude --resume <session-id>`, or `claude --resume <name>` with a name that matches one session, Claude Code restores the permission mode the session was in. Sessions that ended in `bypassPermissions`, `plan`, `auto` or Manual have exceptions. To override the restored mode, pass `--permission-mode` or `--dangerously-skip-permissions`.

**4. Turn bypassing on again if you still want it.** A session that ended in `bypassPermissions` comes back from the terminal in the mode a new session would start in. Enable bypassing at launch with one of its launch flags, or set `permissions.defaultMode: "bypassPermissions"` in user, `--settings`, or managed settings. If that setting lives in what you pass with `--settings`, step 1 applies: the flag has to be on the resume command too.